Claude Haiku 5.5 is an Anthropic model on Claude Platform, released October 7, 2026, and requested through the Claude API with the model ID `claude-haiku-5-5`. It is built for work that arrives in high volume and is sensitive to latency. The typical jobs are classification, routing, extraction, and subagent tasks. An application that labels a large stream of incoming messages, or pulls a few fields out of each one, matches this profile.